The two storage settings of a customer-linked Enterprise Frontier Safeguards (EFS) workspace on Claude Platform both point at the bucket registered for that customer. In the Admin API they are called `safeguards_storage` and `transcripts_storage`. In the Claude Console, you pick the customer's bucket for each storage setting in the **Create workspace** dialog. From its first successful attach, the Amazon S3 or Google Cloud Storage bucket is tied to your Anthropic organization. During the beta, talk to your Anthropic account team before attaching a customer's bucket.